**Q: I hit "Don't allow" when Claude asked to use my connectors in a Slack thread. Did I just turn the feature off for good?**

You didn't. On Claude Tag's personal connector prompt, **Don't allow** declines only the request in front of you. Claude doesn't use your personal connectors, the tools on your own claude.ai account such as email or a calendar, for that request. A later request can bring the prompt back, and you can then choose **Allow** or **Allow with review** if you want Claude to go ahead. Those two are the choices you can save for future tasks with the **Use this choice for future requests** checkbox.